**Decision guide: which error should an MCP upload tool return to Claude?**

A connector from Claude's Connectors Directory that receives files through the experimental `io.modelcontextprotocol/files` extension (expect breaking changes) has two ways to report a problem: a result with `isError: true`, or JSON-RPC error `-32602`. The choice depends on which of Claude's two calls is being answered and on what went wrong.

**First call, which carries file details and no bytes**

- The server can't take the file: return `resultType` `"complete"` with `isError: true` and a sentence in `content` that the user can act on.
- Two files have the same `id`, or a file has `data` that the server doesn't accept: refuse in the same way.
- A file has `size` 0: give it no upload target. If the schema requires `digest` and it doesn't match, return `isError: true`.
- No file needs a target: this isn't an error. Run the tool and return its result.

**Second call, which repeats the arguments and adds `requestState` to `params`**

- The server didn't issue this `requestState`, or it has expired or been used: return `-32602`.
- The tool name, arguments, or user differ from what `requestState` holds: return `-32602`. Compare arguments as JSON values, so that a different member order or number spelling doesn't count as a difference.
- A file never arrived or fails a check: return `isError: true` and don't run the tool. The second call alone is no evidence that the bytes were delivered.

Asking for the file again is not an option on the second call, which must never be answered with another upload request. Whatever the server returns, the upload URL and `requestState` stay out of both results and errors.